**How and when a spend limit increase request was resolved**

While a spend limit increase request in the Claude API is still pending, there is no outcome to describe, so the field for it holds `null`. That field is `resolution`, of type `SpendLimitIncreaseRequestResolution`, and once filled it says how the request was resolved. For timing, the date-time string `created_at` is not nullable, whereas `resolved_at` may be a date-time string or `null`. All three fields are part of the `SpendLimitIncreaseRequest` object.